**My Claude Desktop MDM profile only has `disableAutoUpdates`. Any catch if I add a key that controls sign-in?**

There is one: the profile becomes the device's whole configuration. That happens when you add `disableDeploymentModeChooser` (since version 1.3834.0), which hides Claude.ai sign-in on third-party (3P) deployments, to a profile that sets only app-behavior keys such as `disableAutoUpdates`.

The replacement key `deploymentMode` (since version 4.16336.0) has the same effect in an MDM profile when set to `3p` (third-party connection only) or `1p` (always Claude.ai sign-in), even if the other keys cover only app behavior.

Review what the profile contains before adding either key. With `3p` in particular, Claude.ai sign-in opens unless the configuration names a connection.